**Q: What language is the string after `--transform` in the `ant` CLI? I saw `"{id,name,model}"` in a colleague's script and can't place it.**

That string is a GJSON path, the syntax that the Claude API's `ant` CLI uses to filter or reshape a response before printing. `{id,name,model}` keeps those three fields and drops the rest. On a list endpoint, the path runs once per item, not against the envelope around the items:

```bash
ant beta:agents list --transform "{id,name,model}" --format jsonl
```

```jsonl
{"id": "agent_011CYm1BLqPX...", "name": "Docs CLI Test Agent", "model": "claude-opus-5-6"}
```

Each agent (a beta resource) produces one such line. There is one exception to the per-item rule: with `--format raw`, a list command applies the path to the pagination envelope.